A real-estate listings parser used to nudge Claude toward JSON by writing the opening brace of the reply itself, as a final assistant message. The developer is upgrading to a Claude 4.6 or later model and needs another way to shape the output.

That trick is assistant message prefill, and Claude 4.6 and later models and Claude Mythos Preview reject it with a 400 `invalid_request_error`. On these models the conversation must end with a user message.

The Claude API offers three replacements:

- Structured outputs, on models that support the feature.
- System prompt instructions that describe the reply wanted.
- The `output_config.format` setting.

For the listings parser, the developer deletes the assistant message holding the brace and leaves the listing text as the last user message. He then picks one of the three, first confirming model support if he chooses structured outputs.